# Choosing How to Contribute to the Zoom Plugin's Agent Skills

The Zoom plugin is a partner-built Claude plugin for planning, building and debugging Zoom integrations. It lives at `partner-built/zoom-plugin` in the GitHub repository anthropics/knowledge-work-plugins, and its CONTRIBUTING.md sets the guidelines for the Zoom Developer Platform Agent Skills. The right route depends on what you have to offer.

**You have feedback but no edit.** Raise a GitHub issue for a bug, a gap or an enhancement idea, or post suggestions on the Zoom Developer Forum at devforum.zoom.us. Reportable problems include documentation errors, outdated information, missing use cases or scenarios, and incorrect code examples.

**You have a small fix.** Typos and clarifications take three steps: fork the repository, make the edit, and submit a pull request with a clear description. The guide's wider category of documentation improvement also covers adding missing code examples and updating for new SDK versions.

**You have a new use case or skill.** New skills can bring new use cases, new platform coverage or new integration patterns. Larger changes begin with an issue that discusses the proposal. After that you fork, create a feature branch, follow the skill format guidelines and submit a pull request.

**You need to know where the work belongs.** Canonical skill folder names stay aligned with skills/start/SKILL.md. The current canonical folders include:

- `general`, `rest-api`, `webhooks`, `websockets`, `meeting-sdk`, `video-sdk`, `zoom-apps-sdk`
- `rtms`, `team-chat`, `ui-toolkit`, `cobrowse-sdk`, `oauth`, `zoom-mcp`
- `contact-center`, `virtual-agent`, `phone`, `rivet-sdk`, `probe-sdk`